**Retiring the text file of saved prompts**

Declan, a backend lead, keeps a note on his desktop with a long review checklist covering naming, error handling, and missing tests. Several times a week he opens the note, copies the text, and pastes it to Claude. A second note holds his deployment steps.

Skills in Claude Code Desktop, the Code tab of the Claude desktop app, fit this habit. A skill is a reusable prompt that he can invoke whenever he needs it, and skills suit repeatable tasks; code review checklists and deployment steps are typical examples. To reach them, he types `/` in the prompt box or clicks **+** → **Slash commands**, where custom skills appear alongside built-in commands and plugin skills. With each note turned into a custom skill, invoking it replaces the pasting. The Code tab needs a Pro, Max, Ultra, Team, or Enterprise subscription.